# Design note: an inventory report of Claude workspaces and API keys

Our weekly report lists the organization's workspaces and its Developer API keys, the secrets that applications send with Claude API requests. It draws on two endpoints of the Admin API, the API for managing an organization. Four behaviors shape the design.

**The workspace list can be short by one.** List Workspaces returns the default workspace only for a request that passes `include_default=true`, so the report always passes it. To verify the output by hand, compare it with the **ID** column on the Claude Console's Workspaces page (`platform.claude.com/settings/workspaces`), which shows the default workspace as well.

**The key list includes keys that are gone for good.** Deleting a key on the Console's API keys page (`platform.claude.com/keys/api-keys`) is permanent, yet List API Keys keeps returning it with `status: "archived"`. A plain row count would overstate the keys in use, so the report groups rows by `status`.

**An `"inactive"` key can return.** That status marks a disabled key. Disabling is reversible: **Re-enable** switches the key on again, and its `status` then reads `"active"`. The exception is an organization where **Allow creating new API keys** is turned off, because no key can be re-enabled during that time. The report lists inactive keys separately so that owners can decide whether to delete them.

**The report can't share headers with our Messages code.** Services that call Claude with an organization-scoped key send `anthropic-workspace-id` on every Claude API request, as that scope requires. Admin API requests refuse the header, so the report's requests leave it out.